Some companies treat any binary that starts without their mandatory launcher as a policy violation, because the launcher is what applies the sandbox, the network controls, or the credential injection their security posture depends on. Claude Code starts several processes from its own binary, including its background service, each agent view session, and its relaunch after an update. To bring those under such a policy, an administrator gives Claude Code the absolute path of the launcher, which is then invoked with the Claude Code command as arguments. The variable holding that path is `CLAUDE_CODE_PROCESS_WRAPPER`, available from v2.1.208 and without effect on Windows.